After a week of gloomy headlines, a dentist nearing retirement calls her advisor and asks what would happen to her savings if markets fell sharply. The advisor wants to answer from her actual holdings.

A stress test examines how a portfolio holds up under a given market scenario. The BlackRock Advisor Center connector for Claude can, per its marketplace listing, stress test historical or hypothetical scenarios and show which positions drive the outcome, so the advisor sees the holdings behind the result.

The listing suggests two prompts for this work: "Stress test this portfolio against a 20% market drop" and "How would this portfolio hold up in a recession or if rates rise?" The advisor chooses the scenario and supplies the client context. The connector provides the analytics and does not give investment advice.